**No refund outside policy and no invented scarcity in ACME Tickets**

A buyer who cannot attend should be offered a transfer or a resale listing, with no refund issued by the agent, because the demo's policy refunds tickets only after a cancellation or rescheduling. A buyer asking if anything is left should get live inventory counts, resale prices shown all-in with their premium over face value, a pointer to the event page for the waitlist, and no scarcity claim beyond the counts. These standards for a good storefront answer are stated in the README of the entertainment demo in anthropics/commerce-agents.